**Q: I'm new to this and learn best by pasting something into a terminal. Could someone show me a curl command that fetches local sessions from Claude's Compliance API?**

Here is a minimal request to the List local sessions endpoint:

```bash
curl https://api.anthropic.com/v1/compliance/apps/sessions/local \
    -H 'anthropic-version: 2026-10-21' \
    -H "Authorization: Bearer $ANTHROPIC_COMPLIANCE_API_KEY"
```

Before running it, put your compliance API key in the environment variable `ANTHROPIC_COMPLIANCE_API_KEY`. Keep the double quotes around the `Authorization` header so that your shell expands the variable. The command has three parts: the URL, the `anthropic-version` header set to `2026-10-21`, and the bearer token. It needs no method flag or body, since the endpoint takes a GET request. A successful call returns HTTP 200 with the sessions in a `data` array.